A director of engineering is comparing an automated reviewer with his human reviewers and wants to know how often each speaks up. A tool that comments on everything would be noise, and one that never comments would be useless. Anthropic's case study on Graphite gives a point of comparison. Graphite's reviewer, powered by Claude, was providing actionable feedback on one in five pull requests, the proposed code changes developers submit for review. The case study describes that as nearing what it calls the industry standard, in which one in three pull requests receives human comments. By those figures the AI reviewer commented somewhat less often than human reviewers do, though the case study presents the rates as close.